A laptop lid closes, the connection drops, and a desktop app for cataloguing vinyl collections no longer knows which batch jobs are still going. Its developer looks for a call that returns the jobs of a Claude Managed Agents (beta) session and finds none.

The jobs are workflow runs, which an agent with dynamic workflows starts for work with many pieces, and no endpoint lists them. The session's event history carries the information instead. After reconnecting, the app lists the session's events with `types[]` set to `workflow_run.created` and `workflow_run.status_ended`. A run that was created and has no `workflow_run.status_ended` is open. In Python, with the listed events in `events`:

```python
created = {e.workflow_run_id for e in events if e.type == "workflow_run.created"}
ended = {e.workflow_run_id for e in events if e.type == "workflow_run.status_ended"}
open_runs = created - ended
```

A `workflow_run.error` plays no part here, because it does not end a run.